**Q: Once HIPAA is switched on for our Claude Enterprise org, anything staff can still click is safe for PHI, right?**

That assumption is wrong, and it matters. Enabling HIPAA on a Claude Enterprise plan doesn't place every feature under your Business Associate Agreement (BAA). Each feature lands in one of three categories: covered by the BAA, available but not covered, or disabled. The middle category is the trap, since a feature can keep working for your staff while sitting outside the agreement. Protected health information (PHI) should be processed only through covered features. Administrators therefore need to learn each feature's category and configure the workspace to match. The Implementation Guide for HIPAA Entities on the Anthropic Trust Center gives the status of every feature.